# Help desk thread: "What goes in `.env` on my second tunnel host?"

**Request.** I'm adding a Docker Compose host to our Claude Enterprise MCP tunnel. The prerequisites are met, including the IP allowlist entry and outbound connections. Which image digests should I use, and can I start the stack once `.env` exists?

**Reply.** Take all four values from the `.env` file of the first host, the host that was set up first. The file has this shape:

```bash
cat > .env <<'EOF'
TUNNEL_ID=tnl_01...
TUNNEL_DOMAIN=abc123.tunnel.anthropic.com
PROXY_IMAGE=us-docker.pkg.dev/anthropic-public-registry/images/tunnel-gateway@<gateway-digest>
TUNNEL_CLIENT_IMAGE=us-docker.pkg.dev/anthropic-public-registry/images/tunnel-client@<client-digest>
EOF
```

Starting comes last. The deployment directory and `.env` are step one. Copying the first host's files, protecting the TLS files and storing a connect token follow in that order, and then you run `docker compose up -d`.

**Follow-up.** How do I store the token, and how do I know that the write succeeded?

**Reply.** Run this from the deployment directory and enter the token at the prompt:

```bash
(
  sudo -v && printf 'Connect token: ' && read -rs TOKEN; echo
  [ -n "$TOKEN" ] && printf %s "$TOKEN" |
    sudo install -m 0400 -o 65532 -g 65532 /dev/stdin data/connect-token &&
    sudo ls -l data/connect-token
)
```

The final `ls -l` should list `data/connect-token` with the current time and a size above zero.

**Follow-up.** The stack is up and my first tool call succeeded. May I close this?

**Reply.** Not yet, because another install's tunnel client may have received that call. Check the new host's connection, then repeat the tool call until this host's `mcp-proxy` log contains `request completed` with status `200` or `202`.